**What does `budget_tokens` do, and is it the best way to enable thinking?**

*I inherited code that passes `budget_tokens` to the Claude API. I assumed a hand-set budget beats letting the model decide. True?*

That code uses extended thinking, where you set the thinking budget yourself with `thinking: {type: "enabled", budget_tokens: N}`. In Python on Claude Opus 4.6:

```python
client = anthropic.Anthropic()

client.messages.create(
    model="claude-opus-4-6",
    max_tokens=16000,
    thinking={"type": "enabled", "budget_tokens": 10000},
    messages=[{"role": "user", "content": "..."}],
)
```

Anthropic's evaluations contradict your assumption: adaptive thinking, in which Claude determines when and how much to think, reliably performs better than extended thinking. Claude Opus 4.6 still accepts the request above, but extended thinking is deprecated on the Claude 4.6 models, so consider moving to `thinking: {type: "adaptive"}`.